**How can I tell which permission mode my Claude Code terminal session is in? I don't see the word "default" anywhere.**

Read the status bar under the prompt in the Claude Code CLI. A permission mode determines what Claude may do without asking, and each has its own label there. The `default` mode is displayed as Manual, which is why you won't find that word.

| Mode | Status bar text |
| :- | :- |
| `default` | `⏸ manual mode on` (gray) |
| `acceptEdits` | `⏵⏵ accept edits on` |
| `plan` | `⏸ plan mode on` |
| `auto` | `⏵⏵ auto mode on` |
| `dontAsk` | `⏵⏵ don't ask on` |
| `bypassPermissions` | `⏵⏵ bypass permissions on` |

The label changes with each `Shift+Tab` press as you cycle modes.